# Briefing: Agent Identity as the Basis for Access Decisions

**Subject:** Credential protection, Phase 6 of the agent implementation workflow in Anthropic's guide "Zero Trust for AI Agents"

**The threat.** When agents share credentials or run under generic service accounts, one compromised credential opens every system those agents can reach. The guide expects an attacker using model-assisted code analysis to find static API keys, embedded credentials and shared service-account passwords early, and says to regard them as already compromised.

**The response.** Each agent gets a distinct identity, backed by cryptographic authentication and rooted in hardware wherever possible. This contains the damage from theft and also enables granular access control and accurate audit trails.

**One set of credentials per instance.** The guide's term is credential isolation. Sharing fails in two ways: a thief gains the combined access of every agent using the secret, and revoking that secret disrupts them all. Credentials should never appear in code or configuration files. They should be injected at runtime from secrets management systems that record access and allow emergency revocation.

**Identity between agents.** In multi-agent systems, trust boundaries must be explicit. An agent should confirm another agent's identity and authorization before taking on a delegated task. Every workflow step needs its own authorization check, because the initiating agent's permissions are not to be taken on trust. Logging all inter-agent communications and flagging unusual delegation patterns for review are advised where possible.

**Identity as one factor among several.** Attribute-based access control (ABAC) evaluates agent identity alongside factors such as resource sensitivity, the requested action, time of day, source location and current risk score before granting access. A policy might let routine queries through and block bulk exports, or allow low-sensitivity reads and require step-up authentication for sensitive records. Such policies adapt to circumstances without new roles for each access pattern.